When you enable a Claude Code plugin that brings hooks, those hooks are merged with the ones you already have at the user and project level. A plugin author who wants this behavior declares the hooks inside the plugin, and can add a top-level `description` if desired, though it isn't required. The place for these definitions is the plugin's `hooks/hooks.json` file.